**Minutes: go/no-go meeting for publishing our Claude sign-in app**

*Subject.* Our OAuth app for signing in with Claude (beta; behavior can change) and two listed connectors, Notes and Reports. Both should eventually offer the **Continue with Claude** sign-up dialog box.

**Item 1: tester locked out.** One QA engineer couldn't sign in. **Who can link** on the app reads **Test users only**, and her email address was absent from the **Test users** list. Added during the meeting.

**Item 2: Reports has no test button in the Claude Console.** Causes reviewed:

- Account roles: Console Admin plus a role that manages the listing. Both present.
- Listing published, **Verified**, and limited to one server address. All true.
- **Authentication requirement** set to **Always required**. True.
- No form shown in Claude before connecting. False: Reports asks for a server URL.

A form like that, or a region picker or any other required field, also prevents the dialog box from appearing. Reports is held back.

**Item 3: what to submit.** If the publish dialog displays **Include your connectors**, we may pick up to 10 whose servers use this app's client ID, each tested beforehand; the Console submits them right after the app. Because Anthropic can turn the dialog box on upon approving the app, the web team confirmed it can show the sign-in button to everyone as soon as the status reads **Active**. Notes is included.

**Item 4: Reports later.** If it's fixed while the app is in review, **Submit for review** under **Connectors** on the **Settings** tab might be available, from the default workspace, to join the same review.

**Action.** Check each connector's status separately, since approval of the app doesn't imply approval of a connector.